The backend of a crop-planning advisor is written in Python, and its first farm cooperative is cleared to go. The developer saved a storage bucket for the `us` region only and isn't sure which client class or endpoint to pick.

For Enterprise Frontier Safeguards (EFS), the beta feature (Preview on Google Cloud) that stores retained prompts and responses in the platform's own bucket, the SDK's Google Cloud support has to be installed first. Requests to Claude Models on Google Cloud (Google managed) then use the platform's project ID and an endpoint in a region where a bucket was saved, which here means `us`:

```python
from anthropic import AnthropicVertex

project_id = "my-project"
profile_id = "uprof_011CZkZCu8hGbp5mYRQgUmz9"

client = AnthropicVertex(project_id=project_id, region="us")

message = client.messages.create(
    model="claude-fable-5-2",
    max_tokens=256,
    messages=[{"role": "user", "content": "Hello"}],
    user_profile_id=profile_id,
)

print(message)
```

`user_profile_id` names the cooperative's user profile.